Claude-Agent is the token to match when a website detects Anthropic-hosted agentic browsers, the browsers that some Claude products use to do tasks for users, by their User-Agent header. A rule should test whether the header contains that token and should not compare against the full string, since the other parts of the string can change. A token match alone does not establish that the traffic is genuine, as anyone can send the same header.